# Content retrieval in the Compliance API: purpose, permissions and limits

Claude Enterprise organizations, and only those, can give compliance reviewers programmatic access to what their members create in claude.ai. The Compliance API's content endpoints reach four kinds of material: chats, uploaded files, projects and project attachments. Reviewers apply them to eDiscovery (electronic discovery) exports, to enforcing data loss prevention (DLP), and to responding to account deletions. Sessions in apps such as Cowork and Claude Code fall outside this group, and their transcripts come from the session transcript retrieval endpoints.

Permissions are split by action. Reading requires `read:compliance_user_data` on the Compliance Access Key. The delete endpoints demand `delete:compliance_user_data` as well, so a key used purely for retrieval does not need the second scope.

Chat retrieval is a two-stage process. List chats (`GET /v1/compliance/apps/chats`) pages through metadata and yields chat IDs. Get chat messages then takes one ID and returns that chat's messages, its attached files and its inline artifacts, meaning structured documents that Claude generates inside a chat.

```bash
curl --fail-with-body -sS \
  "https://api.anthropic.com/v1/compliance/apps/chats/claude_chat_01H5CWunD7RpVJ5bHa8RCkja/messages" \
  -H "x-api-key: $ANTHROPIC_COMPLIANCE_ACCESS_KEY" \
  -H "anthropic-version: 2026-10-21"
```

What the second stage can return depends on retention and deletion. Chat, file and project content stays available for as long as the organization's retention policy allows. If a user removes a chat in claude.ai, a trace persists: the chat is still listed, `deleted_at` has a value, `name` is empty, and the messages are returned stripped of content. A hard delete leaves nothing retrievable. Chats reach that state when they are deleted through the Compliance API or when the organization's retention window runs out.